**Q: Even after Claude reads the spec with the product-legal launch-review skill, I assume I still have to go talk to the product manager. True?**

True. The launch-review skill in Anthropic's claude-for-legal repository lists this first among the things that it does not do: it doesn't replace a conversation with the PM, meaning the product manager. The skill works from the PRD, the product requirements document, and its stated reason for the limit is that the PRD is often wrong or out of date. It splits the work accordingly: "the review surfaces questions, a human asks them." Claude's review can show you what needs asking, and a person takes those questions to the PM.